Late on a release day, the engineer behind a veterinary symptom-intake form changes one line, the model ID, from a Claude Haiku 4.5 value to `claude-sonnet-5-6`. Every request to the Messages API now fails. The form had always limited reasoning to a set number of tokens with a setting shaped like `thinking: {"type": "enabled", "budget_tokens": N}`.

Claude Sonnet 5.6 does not accept that kind of thinking budget. It returns a 400 error:

```text
"thinking.type.enabled" is not supported for this model. Use "thinking.type.adaptive" and "output_config.effort" to control thinking behavior.
```

Code coming from Claude Sonnet 4.6, Claude Sonnet 4.5, Claude Sonnet 4 or Claude Haiku 4.5 hits this when it sets a budget. The fix is in the message. Set `thinking` to `{"type": "adaptive"}`, which lets the model decide when and how much to think, remove `budget_tokens`, and steer the amount of thinking with `output_config.effort`.